Comparing a schema as written with the schema as sent, the developer of a pet-adoption site spots two surprises. Every object has gained a line nobody typed, and a format hint on one string field has disappeared.

Both changes come from the SDK helper. For structured outputs, which make Claude's response follow a JSON schema, most Claude SDK helpers transform a schema that uses unsupported features. Removing unsupported constraints is one part of that, and two other steps explain what the developer saw:

- `additionalProperties: false` is added to all objects, which accounts for the new line on each one.
- String formats are filtered, and only those on the supported list are kept, which accounts for the missing hint.

Claude works from this simplified schema. A Java project would show neither change, because the Claude Java SDK doesn't transform schemas.